**When a model never calls `destroy_basket()`**

State can leak on an MCP server if the model creates a basket and forgets to call `destroy_basket()` afterward. What reclaims such state is TTL-based expiry, which servers depended on even while sessions existed. Writing that expiry down, for example "baskets expire after 24h idle", turns an existing practice into a stated rule. SEP-2567, the Model Context Protocol proposal created 2026-03-11 that replaces sessions with explicit IDs, calls this a documented durability policy.